**Design note: minimum Claude Code versions for marketplace source features**

Three features of Claude Code marketplace sources, the objects that say where a `marketplace.json` plugin catalog is fetched from, depend on the installed version. A rollout across several machines should start from the highest version it relies on.

| Feature | Where it applies | Minimum version |
| :- | :- | :- |
| `owner/*` as `repo` | `github` entries in `strictKnownMarketplaces` and `blockedMarketplaces` | v2.1.223 |
| `headersHelper` | `url` sources | v2.1.238 |
| Commit SHA as `ref` | `github` and `git` sources | v2.1.324 |

**Owner wildcard.** In the allowlist and blocklist, `owner/*` covers every repository under exactly that GitHub owner.

**Authentication.** A `url` source can send a fixed map of HTTP headers through `headers`. `headersHelper` is the alternative for short-lived values, a command that prints the headers.

**Commit pinning.** `ref` defaults to the repository's default branch and otherwise takes a branch, a tag, or the full lowercase SHA of a commit on a branch or tag. The SHA form keeps refreshes and auto-updates on a reviewed commit:

```json
{ "source": "github", "repo": "acme-corp/plugins", "ref": "a1b2c3d4e5f6a7b8c9d0e1f2a3b4c5d6e7f8a9b0" }
```

Order matters here. Every machine must be updated before the pin is applied, as versions older than v2.1.324 can't load the pinned marketplace. Two limits remain afterward. Marketplaces with a reserved name, `claude-plugins-official` among them, are refused a SHA. Plugin entries that have their own remote source also keep updating unless each is pinned, such as with `sha` on a `github`, `url`, or `git-subdir` plugin source.